To label the Claude Code conversation you are finishing at the moment you start over, pass the label as an argument. The old session takes the name and the fresh one begins without any:

```text
/clear release-prep
```

Leaving the argument out produces the opposite flow. A name that you chose earlier through `--name` or `/rename` moves forward to the new session, while a title that the AI generated does not. Both outcomes come from the `/clear` command.